A developer is writing a follow-up CI step that lists every reviewed plugin that might reach the network or install extra software. The human-readable table isn't convenient to parse, so he looks for structured results.

The `scan-plugins` GitHub Action from anthropics/claude-plugins-community exposes them in its `scanned` output, a JSON array of full verdicts. Each verdict has these fields:

```
{name, passes, summary, violations, may_make_external_network_calls, may_download_additional_software}
```

For his list he reads `name` together with `may_make_external_network_calls` and `may_download_additional_software`. The `passes` field carries the pass/fail verdict, and `summary` and `violations` hold the review's findings. If his team uses a private policy prompt that asks for more than the required fields, that extra material goes into `violations`. The action redacts credential-shaped strings from a verdict after parsing it.